**Ready-made functions for backgrounds, circles, text and stars**

A solid color background for a GIF frame comes from `create_blank_frame`, and a vertical gradient from `create_gradient_background`. On top of the background, `draw_circle` helps with circles, `draw_text` does simple text rendering, and `draw_star` produces a 5-pointed star. An import can name just the ones needed:

```python
from core.frame_composer import create_gradient_background, draw_star
```

All five helpers belong to `core.frame_composer`, a module in the slack-gif-creator skill for Slack GIFs in Anthropic's anthropics/skills repository.